An architecture firm keeps a rendering machine in its office with years of carefully installed tooling. Its developer would like an agent to run batch jobs there, and she would like to avoid writing the cycle of model calls and tool results herself.

Claude Managed Agents fits through a `self_hosted` environment. In this hosted product, Anthropic runs the agent loop and ordinarily provisions a sandboxed container for each session, meaning each run, where the agent's tools execute. With a `self_hosted` environment, the tools execute on the developer's own worker instead of in that container.

The choice belongs to the environment config, which defines where the agent runs. The agent config still holds the tools, skills, model and system prompt, and Anthropic still runs the agent loop.